For Prompts, the user-controlled server primitive, the Model Context Protocol (MCP) specification version 2026-07-28 gives two examples: slash commands and menu options. A Prompt is an interactive template that an MCP server provides and that a user chooses to invoke. Both examples fit that description, since the user is the one who picks the slash command or the menu option.